**Content capture saves and sessions that already started**

The Content capture checkboxes decide what content, such as user prompts or tool inputs, appears in Cowork's OpenTelemetry events on Team and Enterprise plans. For a chat or a Cowork cloud session that already started, a later save takes effect only after that chat or session next stops running, not while it stays in use. From then on it carries only content that the saved selection still includes. Clearing a checkbox removes that content, and selecting the same checkbox again brings it back. Not every organization has the checkboxes yet.